**Why an organization's plugin might trigger a question**

Users of Claude Desktop on third-party (3P) usually see no prompt when they install or turn on a plugin that their organization provides. A mismatch between description and contents changes that from version 20.10192.0 onward. Suppose the downloaded files of a plugin from the organization's marketplace can run code or otherwise go beyond instructions. Claude Desktop then asks before the install if the plugin's page said **Only adds instructions for Claude**.